**Q: Our company limits which desktop extensions staff can use in Claude. Our computational biology group wants ToolUniverse, and I'm an owner on our Enterprise account. Where do I approve it?**

That restriction is the Desktop Extension Allowlist. On Team and Enterprise plans, an Organization Owner adds ToolUniverse to it as follows:

1. Go to Admin settings > Connectors.
2. Open the "Desktop" tab at the top.
3. Confirm that "Allowlist" is toggled on.
4. Click "Browse".
5. Type "ToolUniverse" in the search field and click it.
6. Click "Add to your team".

Afterwards, tell the group to download the Claude Desktop App. Each member installs the extension from Settings > Extensions by clicking "Browse extensions", "ToolUniverse" and "Install".